Before an app sends a file through chat with the Zoom Video SDK for Web, it should confirm that file transfer is turned on. This is one of the key points in the Zoom plugin's chat guide in anthropics/knowledge-work-plugins. The check belongs ahead of any call to `chatClient.sendFile(file, userId)`, and the method that performs it is `isFileTransferEnabled()` on the chat client:

```javascript
const isEnabled = chatClient.isFileTransferEnabled();
```